Because a custom Claude Tag gateway verifies the whole identity token on its own, it is free to base authorization on any claim, including the Slack channel in `slack_channel_id`. Authorizing by channel confirms neither which agent is calling nor which organization it belongs to, so it is weaker than checking the token subject, and the subject checks should be used in preference. The sample in anthropics/claude-tag-wif-gateway-sample shows this alternative commented out in its example config, under `channel_principals`.